A business school student is writing about why a young AI lab would start with rows and columns. He needs the founders' own sense of the audience's size and of what they hope to give it.

Nico Christie, co-founder of Fundamental Research Labs, spoke to both points in Anthropic's case study of Shortcut, the lab's AI-powered spreadsheet tool and first commercial product. "Excel is used by a billion or so people, spreadsheets by two billion," Christie said. Christie then stated the goal: "Shortcut's mission is to give the feeling we get when using Claude to a billion spreadsheet users around the world." The student should attribute both usage figures to Christie, keep the "or so" on the Excel number, and present the billion users in the second quotation as Shortcut's mission.